**The `content` field of an input message (Claude API)**

`content` is the part of a Claude API input message that sits beside `role`, and it accepts two forms. One is a single string. The other is an array of content blocks, in which every block has a specific `type`. The string form is shorthand for an array holding one block of type `"text"`, so these two messages are equivalent:

```json
{"role": "user", "content": "Hello, Claude"}
```

```json
{"role": "user", "content": [{"type": "text", "text": "Hello, Claude"}]}
```